The routing trade-off in preserved thinking on the Claude API has two sides, and it arises when an older model cannot read a newer model's thinking blocks. If the product needs the reasoning on the affected turns, the conversation stays on the model that produced it and models change only at conversation boundaries. If the product needs the older model on those turns, they run without the newer reasoning, and the product accepts that.